Logs from a wedding-speech drafting service puzzle its developer. A draft takes three minutes to generate, the next request starts three minutes after the draft finishes, and the shared briefing material has to be processed again, even though the gap looks shorter than five minutes.

The arithmetic starts earlier than he assumed. In prompt caching on the Claude Messages API, a cache entry's lifetime (TTL) is measured from the start of the request that writes or reads it, not from the end of the response. Generation time is spent out of the lifetime, so the window for a follow-up equals the lifetime minus the generation time.

With the default 5-minute TTL, a three-minute response leaves two minutes, and his follow-up began six minutes after the clock started. When long responses push the next request past the lifetime, the 1-hour cache TTL is the option to use.